A consultant, Kwame, deploys the same Claude Haiku 5.5 support bot for two clients. The bot trims old messages in the middle of a chat. It runs without complaint on one client's long-standing API account, yet the Messages API rejects its requests on the account the other client opened in September 2026.

Account age explains the difference. Preserved thinking checks that thinking blocks, Claude's encrypted reasoning records, come back with their original context. On Claude Fable 5.1, Claude Opus 5.5, Claude Sonnet 5.5, and Claude Haiku 5.5, it applies only to API accounts created on or after August 31, 2026 (00:00 UTC). Those accounts can no longer edit the messages, tools, or system prompt around a thinking block during a multi-turn conversation.

Kwame can replace his trimming with Compaction (beta), which summarizes older turns. On Claude Fable 5.2 and Claude Mythos 5.2, both accounts would be checked.